**A plugin is used, but no session opens**

Take a day when a plugin is used in a Chat and Cowork unified chat, yet Claude never runs a Bash command or creates or edits a file. No session starts under the rule of November 20, 2026, but the plugin use is still counted, as skill use would be. It goes to the `sessions` object of `chat_cowork_unified_metrics` in List User Activity (Claude Enterprise Analytics API). That object also took in-session tool actions and file edits, so `action_count` and `file_edit_count` could rise or fall.